A teacher who codes on weekends builds a Model Context Protocol (MCP) server for ordering art supplies. Students may choose one to three paint colors, and she wants green as the default choice.

For this elicitation (a request for user input), SEP-1330, created 2025-08-11, offers the multi-select enum without titles:

```json
{
  "type": "array",
  "title": "Color Selection",
  "minItems": 1,
  "maxItems": 3,
  "items": {
    "type": "string",
    "enum": ["Red", "Green", "Blue"]
  },
  "default": ["Green"]
}
```

The field's type is `array`, and the allowed words are listed inside `items`. Separate display names are unnecessary because the values read well. `minItems` and `maxItems` bound the number of picks. The `default` is written as an array, `["Green"]`, even with a single entry. As a Final proposal, SEP-1330 records the accepted design; the current MCP specification has the binding rules.